Between two showings, an agent named Luis wants to ring a buyer who asked about a listing. A colleague told him that her calls get put through for her, yet when Luis asks Claude to call someone, he gets a phone number back.

Both results are normal for the BoldTrail plugin for Claude. The plugin can start a phone call with a contact, and what happens next is based on the user's call settings: BoldTrail either connects the call or returns the number. When the number comes back, Luis has what he needs to dial the buyer himself. The plugin's listed tools include `bridgeCallToContact`. BoldTrail account settings are not available through the plugin, so Claude cannot change those settings for him.